The entry form `owner/repo` points to exactly one repository on github.com, where `owner` is a GitHub organization. In the beta Claude Tag API for Claude Enterprise organizations, a Bundle has a write access list (`repositories`) and a read-only list (`read_only_repositories`). Of all the entry forms, `owner/repo` is the only one that both lists take. An example is `acme/api`.